Noor, a consultant, has two questions before she starts using Claude Code with a client. The client's models are on Microsoft's Foundry platform, so she needs to know whether Claude Code works there. She also wants to push a long chore off her current session so that it runs in the background on the web.

Claude Code 2.0.45 answered both. It added support for Microsoft Foundry, with documentation at https://code.claude.com/docs/en/azure-ai-foundry.

That release also let users send background tasks to Claude Code on the web by starting a message with `&`. For her chore, Noor would put the ampersand first and write the request after it:

```
& update the outdated comments in the billing module
```